**One call for shipping a build and for undoing it**

Your CI job has uploaded a plugin build, its scan allows promotion, and members should now receive it. A day later the build misbehaves and last week's version has to come back. The Claude Enterprise Plugins API handles both moments with the same endpoint, and only the ID in the body differs. For the rollback, put the earlier version's ID where the new one went:

```http
POST /v1/organizations/plugins/{plugin_id}

{"served_version_id": "<an earlier version's ID>"}
```

The field that does the work each time is `served_version_id`.